**`.claude/settings.local.json` and the trust step in Claude Code**

`.claude/settings.local.json` is normally your own file, so Claude Code applies its allow rules and additional directories without the workspace trust step. Two conditions change that: the file is tracked in git, or `.claude` is a symlink. In either case Claude Code treats the file as supplied by the repository and holds its rules until you trust the folder.